Some agent runs at a video-editing startup fail halfway, and the QA engineer cannot tell which tool call went wrong. The managed agent's tools run on the company's own machine through a self-hosted environment, and he wants to see each call go by.

The Anthropic Python SDK's session tool runner, `client.beta.sessions.events.tool_runner(...)`, gives that view. For each call the session is waiting on, it runs the matching tool, posts the result and yields a `DispatchedToolCall`, on which he can read `call.name` and `call.is_error`. It is meant for direct use when you want to observe each call or wire up the working directory and poller yourself.

Two limits apply. This beta interface is async only. It also sends no heartbeats for the work item, whereas the full worker, `client.beta.environments.work.worker(...)`, does send them and keeps the item alive until the session is done.